Going through older telemetry, an analyst named Rafael finds a batch of Claude Code records that nobody remembers enabling. He wants to know what triggered them before he cites them in an incident write-up.

They are `claude_code.safety_event` records from Claude Code v2.1.307 through v2.1.311. Nobody had to enable them individually: the event exported with Claude Code's other OpenTelemetry events and had no separate setting. It recorded cases such as these:

- A check refused a tool call or required a permission prompt, with some calls excepted.
- The sandbox's network proxy refused a connection or request.
- A hook blocked a result or the end of a turn.

Because some calls produced no safety event, Rafael shouldn't present the batch as a full count of refusals. Versions v2.1.312 and later don't send the event, and `claude_code.tool_decision` is the event for refused tool calls.